Outbound web identity federation, an STS capability that must be enabled once per AWS account, accounts for the most common setup error on Claude Platform on AWS. If the enablement step is skipped, no API call goes through. Each request instead comes back with the message `"Outbound web identity federation is disabled for your account"`. Run `aws iam enable-outbound-web-identity-federation` to turn the capability on.